**What comes back after a removal**

Amara maintains an admin panel for a publishing company. When an editor clicks "remove" beside a stored login, she wants to show a short confirmation, and she needs to know what data the reply gives her.

Her panel calls the Claude API's beta Delete a Credential endpoint, `DELETE /v1/vaults/{vault_id}/credentials/{credential_id}`. The reply is a `BetaManagedAgentsDeletedCredential` object, which is a confirmation that the credential was deleted. It has three fields:

- `type`, set to `"vault_credential_deleted"`
- `vault_credential_id`, the unique ID of the deleted credential
- `id`, which is deprecated in favor of `vault_credential_id` and always carries the same value

Amara models the reply with those three fields and builds her message from `vault_credential_id`. Any friendlier label, such as the service's name, comes from her panel's own records.